**Code review: a Claude API search result block in Go**

A pull request adds a helper that wraps a retrieved passage in a `search_result` block, the Claude API content block for passing your own retrieved text to Claude. It uses the Anthropic Go SDK. The submitted version:

```go
// Draft with three problems
block := anthropic.ContentBlockParamUnion{OfSearchResult: anthropic.SearchResultBlockParam{
    Source:  "https://docs.example.com/auth",
    Title:   "Authentication",
    Content: "Send the API key in the Authorization header.",
}}
```

**Comment 1: the pointer is missing.** The `OfSearchResult` member of `anthropic.ContentBlockParamUnion` takes a pointer. Write `&anthropic.SearchResultBlockParam{...}` instead of passing the struct by value.

**Comment 2: `Content` has the wrong type.** `Source` and `Title` are strings, and the draft sets those correctly. `Content` is different: it is a `[]anthropic.TextBlockParam`, so even one sentence has to be wrapped as a text block inside a slice.

**Comment 3: the fourth field is absent.** Besides `Source`, `Title` and `Content`, the struct has `Citations`. Since this helper exists to get cited answers, set that field to an `anthropic.CitationsConfigParam` whose `Enabled` value is `anthropic.Bool(true)`.

The revised version:

```go
block := anthropic.ContentBlockParamUnion{OfSearchResult: &anthropic.SearchResultBlockParam{
    Source:    "https://docs.example.com/auth",
    Title:     "Authentication",
    Content:   []anthropic.TextBlockParam{{Text: "Send the API key in the Authorization header."}},
    Citations: anthropic.CitationsConfigParam{Enabled: anthropic.Bool(true)},
}}
```

In the corrected `Content` line, the outer braces belong to the slice and the inner braces to its single `TextBlockParam`. The resulting `block` can be passed as an argument to `anthropic.NewUserMessage`. Approved with these three changes.